**Q: Surely any agent running my Agent Skill has Node installed already? I wasn't planning to mention it.**

Don't count on that. An Agent Skill should state its prerequisites in `SKILL.md` rather than assume that the agent's environment has them. A short line is enough, for example "Requires Node.js 18+" for a skill whose instructions call `npx`.

For runtime-level requirements there is a dedicated place: the `compatibility` frontmatter field. Declare those requirements there.

The same care applies to other tools your commands depend on. `uvx` and `pipx` are not bundled with Python and each needs a separate install, and `bunx` is only appropriate when the user's environment has Bun rather than Node.js.